**Q: What happens when the merchant agent hits `max_tool_iterations`, and where in the turn does its text reply come?**

In `merchant_agent_runtime`, the Messages API turn loop from Anthropic's `commerce-agents` repository, a turn is made of rounds. Once `max_tool_iterations` rounds have passed, the last round runs without tools. As for ordering, the reply's text is the turn's last round, so it comes after the components and the chips. A model before 5.5 gets a different loop, in which the turn ends on its chips instead (`round_closes_turn` in `commerce_common/turn.py`).